Reviewing database migrations is Oleg's weekly chore, so he wrote a Claude Code add-on that displays each proposed change. In VS Code the change appears as plain, uncolored text with no line numbers, and he wonders whether he passed the wrong language name.

The language name isn't the cause. His add-on is a Claude Code mod, a plugin that returns elements from a `ui.render` hook, and the block is a `Code` element with these props:

```js
language: 'sql',
format: 'diff'
```

The VS Code extension ignores `language`, `path`, `startLine`, `format`, and `wrap` on a `Code` element, drawing it as if they had been left out. Code therefore draws without colors or line numbers, and a `format: 'diff'` block shows the diff's raw text. For VS Code readers, Oleg can state the file name and starting line in a neighboring `Text` element.